Publishing clips to YouTube, TikTok, and Instagram is one of four tasks that a podcast-related plugin in the Claude marketplace lists as supported. The other three are browsing recordings, searching transcripts, and managing content. All four appear in the marketplace description of Riverside, the plugin for the podcast and recording platform of the same name.